**Zoom marketplace custom fields: what scope reads them?**

Two of Zoom's classic OAuth scopes do: `marketplace_custom_fields:read` and `marketplace_custom_fields:read:admin`. Both sit in the Marketplace category of the classic-scopes reference in the Zoom plugin for Claude, which is published in the anthropics/knowledge-work-plugins repository. They carry the identical description, "Read custom field values", and each is associated with a single API, Get user's custom field values. The admin variant therefore lists no additional endpoint compared with the plain one; the two entries match in both description and API.